The connector-mocking pattern in the launch-your-agent skill, described in `mock-connectors.md`, serves founders who want a behaviour that can't be wired yet on Claude Managed Agents. The agent writes schema-true payloads to an outbox or calls a stubbed custom tool, so the real connector becomes a one-step swap in v1. When delivery is the point of the agent, the v0 deliverable is the message itself: the exact Slack message, email or ticket text, or a schema-true payload, saved as an output file ready to paste or send by hand. The next version only adds the sending.